**Runbook: "Did anyone attest to this control?"**

Follow these steps when a colleague asks about an attestation on one of an organization's security controls and you want to see what the Compliance API's Security posture results show.

**Step 1: find the organization's identifier.** Take the linked organization's `uuid` from List organizations. If the next step returns 404, recheck this value, because the path accepts nothing else.

**Step 2: fetch the results and list the attestations.** Send the Compliance Access Key, which needs the `read:compliance_org_data` or `read:org_audit` scope, in the `x-api-key` header along with the version header.

```bash
curl --fail-with-body -sS \
  "https://api.anthropic.com/v1/compliance/organizations/91012d09-e48b-438e-a489-1bebfd8fa6f9/security_posture" \
  -H "x-api-key: $ANTHROPIC_COMPLIANCE_ACCESS_KEY" \
  -H "anthropic-version: 2026-10-21" \
  | jq '.controls[] | {id, status, rating, attestation}'
```

**Step 3: if `attestation` is an object, check whether it is in effect.** The response includes an attestation even while it is not in effect. For instance, `oauth_conditional_access` can carry an attestation with `state` set to `review_due` while its `status` and `rating` are both `not_attested`. By contrast, `directory_sync_enabled` can carry an `in_force` attestation with the status `failed_check_accepted_risk` and the rating `passed`.

**Step 4: if `attestation` is `null`, read `status`.** The field is `null` for as long as the status is `descriptive`, `not_applicable`, or `not_evaluated`. It is also `null` in certain other cases, since the response does not show every attestation.

**Step 5: word the reply carefully.** For a `null`, report that the response shows no attestation for the control. Do not report that nobody attested, because the value does not establish that.